**Keeping company-installed plugins and MCP servers in Claude Code**

Some organizations install plugins and MCP servers for their developers and want that to continue after they begin administering Claude Code from the Enterprise Admin Console. Console settings alone won't do it, because installing them in the terminal is outside what the console can perform. Administrators should check their existing configuration for such plugins and servers before removing anything from developers' computers. If they're essential, the route is to keep managed settings on each computer beside the console.